**Picking the person who approves during testing**

An unreleased app that writes snow-condition bulletins for ski resorts is ready for its first dry run of customer-paid usage. An intern volunteers to click approve, and the developer needs to know whether the intern's account will do.

Linked billing (beta on the Claude API) sets two conditions for this test user. First, the person needs the Admin or Billing role in the test customer's organization, which is the developer's second Claude organization that plays the customer. Second, until the OAuth app is live, linking is open only to people on the app's **Test users** list, so the person's Claude email address must be added there. The intern qualifies only if both are true. Otherwise, choose a colleague who holds one of the two roles and put that colleague's address on the list.